An engineering manager at a publishing company notices that some developers run the newest Claude Code while others run a build from the week before. She has been posting chat reminders asking everyone to pick the same update track, with mixed results.

Claude Code's `autoUpdatesChannel` setting selects the release channel, `"latest"` or `"stable"`, that background auto-updates and `claude update` follow. It can go in any settings file: user, project, local, or managed. Setting it in managed settings, the ones an organization deploys, enforces one channel across the organization:

```json
{
  "autoUpdatesChannel": "stable"
}
```

With `"stable"`, updates follow a version that is typically about one week old and skips releases with major regressions. She should check for developers who installed through Homebrew, because those installs ignore the key. For them, the `claude-code` cask tracks stable.